**Glossary: terms for bringing EFS to your own staff**

**Enterprise Frontier Safeguards (EFS).** A beta offering for Claude. It is available under your agreement with Anthropic, such as the Internal use only terms, the Commercial Terms of Service, and the Service Specific Terms.

**Internal organization.** At a company that offers EFS to its own customers, the separate organization in which staff, such as engineers and analysts, use Claude. It can get EFS under the same EFS terms. Companies that serve no customers with Claude follow the standard setup for EFS on Claude Platform instead.

**Customer-traffic organization.** The name used in this glossary for the organization that carries your customers' traffic. The internal organization is linked to it, and that link can't be undone.

**Legacy zero data retention (Legacy ZDR).** A retention policy that the customer-traffic organization might have for the whole organization. When it does, a new internal organization receives a copy on one condition: the EFS terms must be accepted before the new organization is created. Creating the organization first and accepting the terms afterward does not meet the condition.

**Business Associate Agreement (BAA).** An agreement with Anthropic that matters here in combination with Legacy ZDR. A company that holds both should use EFS in a new organization. It should not confirm that its current organization is free of protected health information (PHI).

**Verification Portal.** The site at https://portal.anthropic.com. It is one of the two channels through which a company with both a BAA and Legacy ZDR must not give that PHI confirmation. The company's account team is the other.